A gym chain's membership manager worries that a shopper could talk a support bot into giving away a paid plan, and he also wants to know afterward whether the bot made things up. Delight.ai treats these as separate jobs at separate times, within an architecture that uses several models. During a support conversation it runs safeguards against prompt injection, and the example that engineer Clara Park gave is close to his worry: someone falsely claiming a paid membership is free. Once the conversation ends, Delight.ai runs a separate analytics pass that does three things. It classifies topics, analyzes sentiment, and checks for hallucinations. Park's reason for using several models is that different tasks have different criteria, so the team chooses a model task by task.